The Claude API's Delete Invite endpoint can be called with curl to delete a pending organization invite:

```bash
curl https://api.anthropic.com/v1/organizations/invites/$INVITE_ID \
    -X DELETE \
    -H 'anthropic-version: 2026-10-21' \
    -H "Authorization: Bearer $ANTHROPIC_API_KEY"
```

Here `$INVITE_ID` holds the ID of the invite, and `-X DELETE` sets the HTTP method. The `anthropic-version` header is optional on this endpoint. The API key, stored in `$ANTHROPIC_API_KEY`, travels as a bearer token in the `Authorization` header.